If a User already belongs to an Anthropic RBAC Group and that membership should be managed in Terraform, it can be imported. The membership is identified by two IDs joined with a slash, in the form `<rbac_group_id>/<user_id>`, group before User. That value is passed to `terraform import` together with the address of the target resource, which in the public beta Anthropic Terraform provider is an `anthropic_rbac_group_member`:

```shell
terraform import anthropic_rbac_group_member.example_rbac_group_member '<rbac_group_id>/<user_id>'
```